The contract-review skill in the AI Lawyer plugin for Claude reviews a contract or other legal document kept in AI Lawyer. Its report covers three points: what the document says, what is unusual in it, and what is missing from it. The skill is meant for occasions when the user asks to review, check, summarize or explain such a document.